**Result content by member in the browser use tool**

Members of Claude's browser use tool (`browser_toolset_20260801`) fall into three groups by result type. Only `screenshot` and `zoom` require an `image` block. The four tab-management members, `new_tab`, `list_tabs`, `switch_tab` and `close_tab`, return exactly one `browser_state` block, which reports browser details such as tabs. Every other member returns a `text` block, holding either a short acknowledgment like `Clicked element ref_2.` or the member's output.